**I'm new to this. Is the Automations.app keyword plugin for Claude only useful for organic search, or does it cover paid ads too?**

It's meant for both. The Claude marketplace listing for Keyword Research Skills by Automations.app describes 12 read-only skills for SEO (search engine optimization) and PPC (pay-per-click advertising). According to that listing, the skills let you discover keywords, analyze search intent and SERPs (search engine results pages), cluster topics, find content gaps, assess difficulty, prioritize, and review negatives. All 12 are described as read-only. Named skills in the set include keyword-discovery, keyword-intent, keyword-clustering, keyword-difficulty, keyword-metrics-methodology and content-gap-analysis.